**Q: I handle app approvals for our team. What does Zoom's API offer for dealing with users' requests for an app?**

The Zoom Marketplace API puts three operations on the path `/marketplace/apps/{appId}/requests`. GET gets an app's user requests (`getAppUserRequests`), PATCH updates an app's request status (`updateAppRequestStatus`), and POST adds app allow requests for users (`AddAppAllowRequestsForUsers`). A related setting has its own path: `POST /marketplace/apps/{appId}/preApprove` updates the app's pre-approval setting (`Updateapppreapprovalsetting`). The `preApprove` segment is written in camel case. All four operations are listed under the App tag in the Zoom plugin's Marketplace reference, which is part of Anthropic's knowledge-work-plugins repository.